**Q: I assumed the CrowdStrike Falcon Fusion plugin ships with no sample workflows and Claude has nothing to reference. Is that so?**

That assumption is mistaken. The CrowdStrike Falcon Fusion plugin includes 25 example workflows, drawn from CrowdStrike's Content Library, that serve as reference implementations. Its Claude marketplace listing describes these examples as "production-grade." They come alongside the plugin's five skills for orchestration, authoring, deployment, execution, and lookup file management, which Claude uses to build Falcon Fusion workflows from a natural language description of what you want to automate.